Launch Claude Tag is the final step of setup for Claude Tag, which is Claude working in a team's Slack channels on Team and Enterprise plans. The step adds Claude to channels and turns the product on. It asks the Owner to select at least one public Slack channel for Claude to join. Any existing public channel works, or the team can create one for the pilot, and the same channel can be used to verify the setup.